A developer maintains a customer support agent for an online retailer, and a newer model has just been released. He remembers how tedious it was to retune his hand-built tool loop after earlier releases and asks how much he must rebuild this time.

If the agent runs on Claude Managed Agents, Anthropic's APIs for building and deploying production agents, Anthropic describes three steps: update the agent to use the new model, rerun the evals (the team's tests of agent quality), and ship the improvement. The architecture underneath is left untouched, Anthropic says.

The product's structure explains why the change is small. In Managed Agents, an agent is a configuration made of a model, a prompt, a set of tools and guardrails. The environment, meaning the sandbox container, its networking rules and pre-installed packages, is a separate resource. The developer's edit goes to the model in the agent's configuration.